After three intense weeks and a string of merged pull requests, a prolific newcomer to the Model Context Protocol (MCP) project wonders why output alone doesn't earn merge rights. Waiting feels like bureaucracy to her.

SEP-2148, the MCP Contributor Ladder (created 2026-01-15, status Final), defines the project's roles and attaches minimum timelines to advancement. Those waits exist for security and trust-building, for four stated reasons. Trust comes from behavior demonstrated over time. Handing out privileges rapidly raises security risk. Understanding the project deeply takes sustained engagement. Patterns in how someone behaves show up only across longer periods.

Three of those reasons depend on elapsed time and the fourth warns against speed, so a short burst of work cannot replace the wait. Her route is continued participation until the minimum is met, which makes her eligible for consideration without guaranteeing advancement.